**Annotated trace: where Claude Sonnet 5.5 thought during a bug-fixing loop**

The run below illustrates a coding agent on the Claude Messages API. It uses Claude Sonnet 5.5 with adaptive thinking, the mode in which Claude determines when and how much to think, and with `output_config.effort` set to `high` on every request. The developer chose `high` because agentic coding benefits from higher effort, and this bug was a hard one.

| Request | Input | Thinking block? |
| --- | --- | --- |
| 1 | Bug report | Yes, long |
| 2 | Result of a file listing tool | No |
| 3 | Result of a failing test run | Yes |
| 4 | Confirmation that a file was saved | No |

**Requests 1 and 3.** Under adaptive thinking, effort influences both the frequency and the depth of thinking. At higher levels Claude Sonnet 5.5 starts thinking more readily and continues for longer. At a lower level it could omit thinking completely when a problem is simple.

**Requests 2 and 4.** The missing blocks are not a sign that the effort value was ignored. A follow-up request in a tool-use loop that does nothing except process tool results may go without thinking at every effort level, high ones included. Code that parses the responses should not assume a thinking block in each one.

**The loop as a whole.** Effort governs the work put into each response. To give guidance that spans all the requests, a developer can use task budgets, which hand Claude an advisory token budget for the full agentic loop so that the model can regulate itself on long tasks.